**Console session viewer overview**

Anthropic's Console includes a session viewer for Claude Managed Agents, opened from the sidebar through **Managed Agents** -> **Sessions** and available to Developers and Admins only. It allows debugging with no code, before you parse the event stream yourself. Its parts are a session list, a timeline minimap, a transcript and an Inspector side panel. Appending `?event={event_id}` to a session URL produces a deep link to a single event, which is handy in an error report next to the Console link.